**The containers for browser-use-demo are up. Where do I go now, and can I watch the browser while Claude uses it?**

You can watch it. Once running, the `browser-use-demo` quickstart from Anthropic's `claude-quickstarts` repository exposes three interfaces:

- **Main UI:** http://localhost:8080 serves the Streamlit interface, where you enter prompts for Claude.
- **NoVNC browser view:** http://localhost:6080 lets you see the browser.
- **VNC:** any VNC client can connect to localhost:5900.

A typical first run is to open port 8080, enter one of the README's sample prompts such as "Navigate to news.ycombinator.com and tell me the top 3 stories", and keep port 6080 open in another tab to see the browser.